**Which tools does the Consensus connector expose to Claude? I'd like the exact names.**

The Consensus connector for Claude provides eight tools, listed on its Claude marketplace page as follows:

```
search
create_thread
add_to_thread
get_thread
find_threads
get_full_text
get_references
get_citations
```

Besides `search`, four of the eight have "thread" in their names: `create_thread`, `add_to_thread`, `get_thread`, and `find_threads`. The remaining three are `get_full_text`, `get_references`, and `get_citations`. Together, these tools make up the connector that links Claude to peer-reviewed scientific literature, searching academic papers from Semantic Scholar, OpenAlex, and PubMed.